So that an issue with one end customer can be isolated from the others, each request under Enterprise Frontier Safeguards (EFS, in beta) on Claude Models on Google Cloud (Google managed) names that customer's user profile. Python SDK callers pass `user_profile_id=profile_id` to `client.messages.create`, and the SDK turns the value into a request header. Platforms that pass along headers received from their end customers must overwrite that particular header. Its name is `anthropic-user-profile-id`.